**Setting `budget_tokens` when thinking can't be turned off**

Extended thinking, requested with `"thinking.type.enabled"` and `budget_tokens`, is accepted by exactly one of the Claude models whose thinking is always on. That model runs in adaptive mode if `thinking` is left unspecified, and supporting a budget doesn't make thinking optional. Asking to disable it yields a 400 with this text:

```text
"thinking.type.disabled" is not supported for this model. Thinking defaults to adaptive mode when not specified; use "thinking.type.enabled" with "budget_tokens" for extended thinking.
```

The model is Claude Mythos Preview.